Ports 8080 and 8081 are the ones that Claude Code's self-hosted Agent Proxy uses when no address is configured: `:8080` for its listener and `:8081` for its health listener. To move either one, write the new address as `host:port` or `:port`, and keep the two ports different from each other. The main listener moves with the `SELF_HOSTED_AGENT_PROXY_LISTEN_ADDR` environment variable, while the health listener moves with `SELF_HOSTED_AGENT_PROXY_HEALTH_ADDR`.

```bash
# Example: different ports, one host:port form and one :port form
export SELF_HOSTED_AGENT_PROXY_LISTEN_ADDR=127.0.0.1:9090
export SELF_HOSTED_AGENT_PROXY_HEALTH_ADDR=:9091
```